`refresh`, nested under `auth` in an `mcp_oauth` vault credential (OAuth tokens for an MCP server) in Claude Managed Agents (beta), turns on auto-refresh. Anthropic posts the `refresh_token` grant to the URL given in its `token_endpoint`:

```json
{
  "refresh": {
    "refresh_token": "<refresh token>",
    "client_id": "<your OAuth client_id>",
    "token_endpoint": "https://api.notion.com/v1/oauth/token",
    "token_endpoint_auth": { "type": "none" }
  }
}
```

If all you have is an access token with no refresh capability, omit the block entirely. The credential then works until that token expires, and afterward the agent loses access.